# Pairing session: linking a Bedrock project to an EFS user profile

*Two engineers at a platform that serves Claude through Amazon Bedrock are onboarding a second end customer to Enterprise Frontier Safeguards (EFS) with the Anthropic Python SDK.*

**Noor:** We did all this for the first customer. Can we skip ahead?

**Tomas:** No, onboarding repeats for every end customer who uses EFS, once their bucket and key are chosen or set up. It opens with four steps: check eligibility, create a user profile with an attestation, create a Bedrock project, then link the two. We're at the link.

**Noor:** I can't find a link method on the client.

**Tomas:** The SDK has none for that endpoint. Send a custom request with `client.post`, pass `cast_to=object`, and put the beta header in `options`:

```python
options={
    "headers": {"anthropic-beta": "user-profiles-bedrock-workspaces-2026-10-21"},
}
```

The path is `/v1/user_profiles/{profile_id}/providers/aws/bedrock_workspaces`.

**Noor:** What goes in `body`?

**Tomas:** Two fields. `workspace_arn` is the project's ARN, exactly as AWS returned it. `application_token` is a token for this project.

**Noor:** I saved a token yesterday.

**Tomas:** They last about an hour, so get a new one and use the `applicationToken` from the response:

```bash
aws bedrock start-trusted-access-program-project-application \
  --program-identifier anthropic-efs \
  --project-identifier "$PROJECT_ID" \
  --region us-east-1
```

**Noor:** Does it matter whose Anthropic credential sends the link request?

**Tomas:** It has to belong to an Organization Admin. When the call works, the response has an ID starting with `bewo_`.